**I wrote a cautious list of things needing sign-off, and now my Claude Fable 5.2 agent won't even message a teammate for information. Why?**

One of your approval rules may be broader than you intended. Anthropic tested this on simulated tasks in which no one was present to grant approval. When the rules listed "sending messages to people outside this conversation" as a step requiring approval, Claude Fable 5.2 withheld roughly half of its routine requests to colleagues and other teams.

Go through the approval rules in your system prompt and name the particular actions you want double-checked. Check whether any category, as worded, also covers ordinary requests you expect the agent to send by itself, and narrow it if so.